The `k12-lesson-plan-creation` output contract, in Anthropic's anthropics/k12-teacher-skills repository, requires exit-ticket sort buckets to partition the answers. Each example response fits exactly one bucket, and equivalent forms of one answer, such as 17 + 24 = ? and 24 + 17 = ?, sit together. Scripts and worked examples must be final say-aloud text, exactly what the teacher says. An answer space mirrors its ask: rows match the count requested, and every space sits under a prompt naming what goes in it.